A data engineer at a state university lab wants Claude's sandboxed tools in Claude Desktop to download files from a mirror server that has only an IPv6 address. Her workaround has been fetching the files herself and handing them over. Her laptop already has a working IPv6 connection.

Claude for Government has a setting for this case, **IPv6 in the sandbox**, which lets tools in the sandbox reach IPv6-only hosts through the computer's own IPv6 connection. It is off by default, so her administrator turns it on under **Sessions and access** on the **Config** page. It applies to Claude Desktop 1.52386.0 or later on macOS and Windows, and earlier versions ignore it. **Allowed network hosts**, the list of hostnames that tools may reach, still applies, so the mirror's hostname must be allowed there too.